A consultant builds an inventory script for several clients and plans to have it look up each remote MCP server that a client has added. One client has Claude Enterprise, and another has only a Claude Console organization for its developers. She wonders whether the same script will serve both.

It will serve only the first. The lookup she needs is the Get Connector endpoint, `GET /v1/organizations/connectors/{connector_id}`, part of the Connectors API in the Claude API. That API is in beta and is available to Claude Enterprise organizations only. It is not available to Claude Platform (Claude Console) organizations, and it is also not available to organizations with HIPAA readiness enabled.

Before pointing the script at a client, she checks both conditions: the organization is on Claude Enterprise, and HIPAA readiness is not enabled. For eligible clients, each request carries the header `anthropic-beta: ce-connectors-2026-09-16`.